**Weak and strong prompts for Claude Code: a comparison**

Anthropic's guide on scaling agentic coding repeatedly sets a weak request beside a stronger one. Four of its pairings follow.

| Situation | Weak request | What the guide recommends |
|---|---|---|
| Starting an authentication system | "build a user authentication system" | Have Claude Code write comprehensive tests first |
| Adding a feature | One massive "build everything" request | "write tests for user registration" followed by "implement the registration logic to pass these tests" |
| Reporting a UI defect | "the button looks weird" | "the login button extends 20px beyond the container border on mobile screens" |
| Improving performance | "make it faster" | "optimize the database query to reduce response time from 2 seconds to under 500ms" |

The first two rows come from the guide's advice on test-driven development, where tests precede implementation. The initial authentication tests should define success by covering authentication flows, edge cases, error handling and security requirements. Scope then widens gradually, once core functionality is working and tested, and each new feature gets its tests written before it is implemented. According to the guide, this prevents scope creep and maintains code quality.

The third row concerns visual debugging. The guide pairs the exact description with screenshots for UI issues. Command-line tools get an equivalent treatment, with the developer sharing terminal outputs from before and after.

Technical precision is the point of the fourth row, where a vague term gives way to specific technical language. The guide adds that concrete examples and constraints give clearer direction than abstract requirements, as in "Follow this existing API pattern [paste code]" or "Use this coding style [share style guide]."